A dedicated container or virtual machine is the recommended home for the desktop in computer use, the Messages API feature that lets Claude operate software through screenshots, clicks and typing. It should hold only what the task needs. The reason is that Claude acts on whatever is on the screen, and text in a web page or an image can override the developer's instructions or lead Claude into mistakes. Isolating the desktop limits how much harm a single wrong action can do.